Internal dashboards at a pet-supplies retailer look healthy since Claude took over ticket routing. The head of support still asks whether shoppers actually feel well served, and the developer has only a folder of thank-you emails to show.

Customer satisfaction scores, known as CSAT, fill that gap. They reflect overall customer happiness with the support process and are often gathered through surveys sent after an interaction. They belong among routing success criteria because effective routing contributes to higher satisfaction.

The developer can send a short survey when each ticket closes and track the resulting score. The aim is a CSAT of 90 percent or higher, and top performers often achieve at least 95 percent. Since the measure can be useful with or without a large language model, any earlier survey results give the retailer a point of comparison.